**Where do I find my skills, plugins and scheduled tasks after importing a Claude Desktop (3P) export? They all seem disabled.**

Claude Desktop on third-party (3P) imports these items switched off, and each kind is enabled in its own place:

* **Plugins and skills:** open **Plugins > Your plugins > Show all** and look under **Not active**. A plugin that needs keys or settings will need you to enter them.
* **Scheduled tasks in the Claude tab:** open **Scheduled** in that tab. Where a task used folders or files, pick them again.
* **Code scheduled tasks:** open **Scheduled** in the **Code** tab.

Disable a scheduled task on the old device before enabling it here, since otherwise both devices run it.